**Q: Set `cache_control` on a short system prompt, got a normal answer, but both cache counters are 0. Bug?**

Probably not. Prompt caching in the Claude API is meant for long text, so each model has a minimum length for the prefix, which is everything from the start of the request through the marked block. On Claude Opus 5.5 the minimum is 512 tokens, and on some older models it is as many as 4,096 tokens. When the prefix falls short, Claude answers the request as usual and nothing is cached. The sign is what you saw: `cache_creation_input_tokens` and `cache_read_input_tokens` in `usage` are both 0. Compare your prefix length with your model's minimum.